**I'm new to building on the Claude API. When do I actually have to care about Claude thinking between tool calls?**

Interleaved thinking, Claude's reasoning after one tool result and before the next call or answer, is relevant in three situations:

1. You are building an agent whose next step depends on what a tool returns.
2. You notice reasoning appearing in the middle of a loop of tool calls.
3. You are setting output limits or estimating cost for a task that makes many tool calls.

On the third point, each round of thinking is billed as output and then as input for the remainder of the turn. The `max_tokens` parameter applies per request, so it doesn't cap the full loop; a task budget gives Claude a target for the turn.